The Math Olympiad plugin, a competition math plugin in the Claude marketplace on claude.com, checks proofs by what its listing calls adversarial verification. According to the listing, this approach "catches what self-verification misses." The checking is done by verifiers that start from a fresh context, and they attack each proof by looking for specific failure patterns.